No deletion happens without the user's approval: that is one safeguard Anthropic sets on an agent that really changes files and acts in connected tools. Another is scope, since Claude is designed to stay inside the folders and tools the user picked. A third is optional: turning on permissions settings makes Claude present its plan and pause for sign-off before significant steps. Redirecting or halting the work is possible anytime. These controls govern Claude Cowork.